A personal finance newsletter writer is putting together a short table of money-related add-ons for Claude. One column records exactly which tools each add-on names, and she needs the entry for the one about credit scores.

For Intuit Credit Karma, a plugin in the Claude marketplace, the entry is short. Under the heading "Tools", its listing at claude.com/marketplace/plugins/intuit-credit-karma names one tool:

```
get_credit_factors
```

The tool's name lines up with how the listing describes the plugin, which is "Credit score factors & insights". According to the listing, Credit Karma gives a breakdown of the key factors affecting a credit score, including payment history, credit utilization, and credit age, and shows how the user is rated on each. The writer enters `get_credit_factors` as the single tool in her row for Intuit Credit Karma.